**Q: We're hiring a design agency that will probably use AI tools, and the contract doesn't mention AI at all. What would Anthropic's IP clause review skill say?**

It would rate that 🟠 High. The `ip-clause-review` skill in the claude-for-legal `ip-legal` plugin tells Claude to check for three things: an AI-use disclosure obligation, a representation about AI's role in the deliverables, and a mechanism to identify which portions are AI-assisted and which are human-authored. The High rating applies when these are absent and AI-assisted creation is foreseeable, as in consulting, development, content creation and design. The recommended fix is: "Add an AI-use representation and a disclosure obligation." Claude also attaches a review tag saying the copyright status of AI-generated works is an evolving area that should be verified against current Copyright Office guidance and case law.